**The "Build an async tool loop" tutorial**

"Build an async tool loop" is the Claude docs tutorial for async tools on the Messages API. It has programs in Python, TypeScript, C#, Go, Java, PHP, Ruby and Rust. Each program comes in five parts that go in one file, in order. The programs omit the same things as the reference Python loop: progress updates, further user messages, failed requests beyond the SDK's retries, the cases for server tools, the MCP connector and programmatic tool calling, and settings such as `thinking` and `fallbacks`.